Requests to `/v1/messages` that let Claude ask for shell commands have a stated data handling status on Claude Platform. For HIPAA readiness the status is eligible. For zero data retention it is also eligible, subject to restrictions on Covered Models. The feature these statuses describe is the `bash` tool, which operates client-side, with execution taking place in the developer's environment.